**"Cloud sessions cannot be created from a --restricted session: they would not enforce it." Fix?**

You have two options in Claude Code. The first is to stay where you are and run the task locally, inside the restricted session.

The second applies only if you control how the session was launched. Start a new `claude` session without the `--restricted` flag, then create the cloud session from that new session. If someone or something else launches Claude Code for you with `--restricted`, running the task locally is the route left to you.

Claude Code blocks the request because a cloud session would run outside the restricted process and wouldn't enforce restricted mode. It refuses before contacting the server, so the failed attempt created no cloud session.